# How to Notice a Cut-Off Claude Reply in a Raw HTTP Client

If a Claude API stream is interrupted, the client may be left with only part of the content, and it should handle that case. A client that uses raw HTTP instead of an SDK can recognize the situation from the stream's own structure.

**Step 1. Split the response into events.** The response body is in Server-Sent Events (SSE) format. A blank line ends each event. Within an event, the `event:` line names the type and the `data:` line carries JSON.

**Step 2. Know the full sequence.** A reply made of a single text block runs in this order:

1. `message_start`
2. `content_block_start`
3. `content_block_delta`, for each token or chunk
4. `content_block_stop`
5. `message_delta`
6. `message_stop`

**Step 3. Record the two closing markers.** Both are tiny:

```
event: content_block_stop
data: {"type":"content_block_stop","index":0}

event: message_stop
data: {"type":"message_stop"}
```

The first closes one content block and identifies it by `index`. The second closes the entire message. They appear side by side here only for comparison; in a real stream `message_delta` falls between them.

**Step 4. Judge what arrived when the connection ends.**

- No `content_block_stop` for a block that was opened: that block's text may break off anywhere.
- The block was closed but `message_stop` never came: the message as a whole was not marked complete, and `message_delta`, which carries the stop reason and token usage, may be missing as well.
- `message_stop` was received: the message is complete.

**Step 5. Act on the result.** In the first two cases, mark the collected text as partial before passing it on, so that later code does not mistake it for a whole reply.